**My understanding is that I can put a Zoom meeting, and even phone features, inside my own app using a General App. Correct?**

Yes. A Zoom General App, the modular Zoom Marketplace app type, supports embeds, which are SDKs that place Zoom functionality in your app. The App Types reference in the partner-built Zoom plugin for Claude lists three of them. The Meeting SDK embeds Zoom meetings, the Contact Center SDK embeds Contact Center, and the Phone SDK embeds Phone functionality. For the two things you mention, the relevant embeds are the Meeting SDK and the Phone SDK.